**How to start a discovery analysis in Claude**

Claude's discovery analysis begins with two steps: the lawyer uploads the discovery documents, then tells Claude what they need to understand about the case. In a contract dispute over a failed software project, for example, the prompt could ask Claude for a chronological timeline with document citations, an analysis of patterns around scope changes and deliverables, and an identification of the strongest evidence and the key witnesses for depositions.